**`managed_settings.trigger` in Claude Code telemetry**

`managed_settings.trigger` is an attribute of `claude_code.managed_settings_resolved`, the OpenTelemetry event in which Claude Code v2.1.274 or later reports the managed settings a session resolved. It says why the event was sent and takes one of three values. `"startup"` marks the event logged once at session start. `"change"` marks an event logged because the managed settings or the policy helper's state changed later in the session. `"refused"` marks an event logged because a managed settings policy stopped the session. In an interactive session in a folder the user hasn't trusted, Claude Code doesn't export the refusal event.